`client.beta.messages.create` is the TypeScript SDK call for a Claude API request with server-side refusal fallback, a beta feature that re-runs a declined request on another model within the same call. The request lists the beta in `betas` and the fallback model in `fallbacks`. Here Claude Fable 5.2 is the primary model and `claude-opus-4-8` is the fallback. Amazon Bedrock, Vertex AI, Microsoft Foundry and the Batches API do not take `fallbacks`, and it is unlisted for Claude Platform on AWS.

```typescript
const response = await client.beta.messages.create({
  model: "claude-fable-5-2",
  max_tokens: 16000,
  betas: ["server-side-fallback-2026-07-01"],
  fallbacks: [{ model: "claude-opus-4-8" }],
  messages: [{ role: "user", content: "..." }],
});
```